**Getting an agent to find what the repository already holds**

Amara maintains an open-source charting library. Contributors have written skills for Claude, covering jobs like preparing release notes, and committed them to the project. She is now setting up an agent in Claude Managed Agents to work on the code, and she wonders where those files must live for the agent to find them, and when it looks.

According to Anthropic's August 7, 2026 changelog, any skills in a mounted repository's `.claude/skills` folder are discovered at session start. A mounted repository is one attached to the session. So Amara keeps the skills in `.claude/skills`, mounts the repository, and starts a session. Because discovery happens when the session starts, she makes sure that the release notes skill is in that folder before she launches the session.